**Common findings under AI governance**

The AI governance category, eighth in the launch review framework of Anthropic's product-legal plugin (anthropics/claude-for-legal), identifies three issues that commonly appear:

- The use case is not in the AI registry.
- A vendor's AI terms permit training on inputs.
- Automated decision-making lacks a human-in-the-loop design where one may be required.

A human-in-the-loop design keeps a person involved in the decision.